A "fast SLA" for reviews pulls against a rule that "every launch requires GC sign-off". Switching on scrutiny of AI-feature claims likewise clashes with having no AI policy commitments set in `/ai-governance-legal`. Both pairs illustrate an internally inconsistent product counsel profile, and Claude is instructed to point out the tension when an edit would produce one. That instruction is a guardrail of the `/product-legal:customize` skill in the product-legal plugin of Anthropic's anthropics/claude-for-legal repository.